**The trend line points up, so why stop editing prompts?**

*Looking at the chart for my Claude app's eval hill-climb, each recent round sits slightly above the one before. I'd call that momentum and keep going.*

Look at the intervals around those points. A plateau is judged by whether the score has moved outside noise, and point estimates can drift upward while the intervals keep overlapping. Several consecutive rounds of that means you're likely at a plateau, whatever the slope suggests.

Before another content round, spend one categorizing. A fresh analyzer sorts the remaining train-split failures by root cause, for example an artifact gap, a grader disagreement or a harness problem. More content edits are the remedy for an artifact gap; grader and harness failures need the grader or harness fixed.